Grace wrote a style checker that Claude Code runs as a hook. After Claude moved into an isolated copy of the repository mid-session, her script kept inspecting the original folder instead of the files Claude was changing. Her hook command is:

```
${CLAUDE_PROJECT_DIR}/.claude/hooks/check-style.sh
```

Hook paths don't follow Claude into a git worktree, which is a separate working directory with its own files and branch. After Claude enters one, `${CLAUDE_PROJECT_DIR}` keeps pointing at the directory where the session started, so the command above still runs the script from there.

The worktree path reaches hooks another way. The `cwd` field in the hook's input JSON holds the worktree root, and it changes again whenever Claude runs `cd`. Grace should read `cwd` in her script when it needs the worktree path.